**Q: I redirected an `ant` command into a file with `>`, the request failed, and the error isn't in the file. Did the CLI swallow it?**

It didn't. When the Claude API returns an error, the `ant` CLI writes its whole report to stderr, and `>` captures only stdout. The command also exits with code 1, which is the signal for a script to check. The report opens with the method, the URL and the response status, and the response body follows. The opening line looks like this:

```text
GET "https://api.anthropic.com/v1/agents/agent_011CZZVDfwpymJkThABEftc3": 404 Not Found
```

To save the report, redirect stderr:

```bash
ant beta:agents retrieve --agent-id agent_011CZZVDfwpymJkThABEftc3 2> error.log
```